`client.beta.user_profiles.update` in the Anthropic Python SDK marks one of your customers as eligible for zero data retention (ZDR) on the Claude API. Pass the user profile ID, the attestation naming the eligibility list version that you matched against, and the beta. Replace both IDs with your own. The returned profile shows the mark in `policy_attestations`.

```python
client = anthropic.Anthropic()

profile = client.beta.user_profiles.update(
    "uprof_011CZkZCu8hGbp5mYRQgUmz9",
    policy_attestations={
        "efs_edc_20261119": {
            "type": "list",
            "eligibility_list_id": "elst_011CZkZEw1jJdr7oATSiWoB2",
        },
    },
    betas=["platform-efs-attestation-2026-11-05"],
)

print(profile.policy_attestations)
```